An agent that localizes a video game runs on Claude Opus 5.6, holding the style guide, the glossary and hours of decisions in its conversation. Some jobs are rote, such as checking that menu strings fit their buttons, so the developer changes the model name on those requests to Claude Haiku 5.5. Each of those requests then reads nothing from the cache that Opus wrote.

Prompt caches on the Claude API are model-scoped. An entry written by one model cannot be read by another, and a model switch invalidates the tools, system and messages caches together. No request form carries a cache across the switch.

Keep the main loop on Claude Opus 5.6 for every turn. For the rote checks, spawn a subagent, a separate conversation that handles one sub-task, on the cheaper model. The main conversation's model never changes, so its cached prefix stays readable.